Grouping uploaded files by Microsoft Purview sensitivity label calls for a key that is always present. In Anthropic's Compliance API, where labels are a Claude Enterprise beta, most fields of a label entry don't qualify: `label_name`, `entra_tenant_id`, `set_at`, and `has_protection` may each be missing or `null`. The stored `label_name` may also disagree with the display name in Purview, which you get by listing your labels in Microsoft Purview. The dependable key, and the one to match against that list, is the GUID in `label_id`.